**Replaying a conversation that includes search results**

When an application rebuilds conversation history for the Claude Messages API, retrieved content has to go on the user side. Putting it in an assistant turn as a search result gets that message rejected. In a typical replay, the assistant turn holds text and the `tool_use` block that calls the search tool, and the next user turn holds the `tool_result` with what was found. That layout follows the rule for `search_result` blocks: user messages only, with tool results inside them counting as a valid location.